Two teammates each add a secret to a Claude Managed Agents (beta) vault without thinking about where it gets substituted. One uses the Claude Console and leaves the form's body injection option off, so the secret goes into headers only. The other sends a create request with no location object, so substitution is active in headers and bodies. The setting behind the difference is `injection_location` on `environment_variable` credentials, whose starting value depends on the route used to create them.